**Pre-run checklist for a Claude API cache probe**

A cache probe checks prompt caching on the Claude API by sending one request twice and comparing the token usage in the two responses. Go through these items before executing one.

1. **Stack.** Is the probe a scratch script in the project's own language and setup? A Ruby application gets a Ruby script, and a Java service gets a Java one.
2. **Request choice.** Does the request resemble what the application really sends? The probe is meant to use a representative request, not a minimal test message.
3. **Sameness.** Are the two sends byte-identical? Look for timestamps, random identifiers or anything else regenerated between the calls.
4. **Tool effects.** Do any tools in the request write, delete, send or otherwise mutate state? The probe may execute them. If the answer is yes, direct it at a scratch environment.
5. **Approval.** Has the spend been approved? The two calls use real tokens.
6. **Packaging.** Is the script included with the diff that changes caching? The two travel together so that the developer receiving the change can run the probe once before applying it and once after, then compare the usage meters directly.

As an example, take a calendar assistant whose request includes a tool that creates events. Item 4 sends its probe to a scratch calendar. Item 3 catches a "today's date and time" line if the prompt is rebuilt for the second call. Item 6 puts the script in the same change as the new `cache_control` marker.